A community radio station's volunteer developer supervises a Claude Fable 5.2 agent from his phone while it upgrades the playlist system. The agent pauses before a schema change, and his habit is to tap out "continue" between songs.

When asking Claude Fable 5.2 to keep going, the better reply states exactly what is wanted. A bare "continue", a "go" or a thumbs-up doesn't say which action is approved or where it should happen. In place of any of those, he can send:

```text
Yes, run the migration on the staging database
```

That message names both the step and its target. If the station later adds quick-reply buttons to its admin page, each button can send a specific sentence of this kind to Claude Fable 5.2 instead of a single word or an emoji.